**Q: Quarter's ending and I have a business review coming up with one of my partners. Can the EULER for Partner Managers plugin draft that, and do I need some special phrasing?**

It can. The skill for this job is `generate-qbr`, one of the skills in the EULER for Partner Managers plugin on the Claude marketplace. Using EULER MCP tools, it generates a Quarterly Business Review (QBR) document for a specific partner. As for phrasing, the skill's description says to use it whenever the user mentions a QBR, a quarterly review or a partner business review, so those everyday terms match what it is intended for. Note that the document covers one partner; the plugin handles a whole-portfolio view through a separate skill, `portfolio-pulse`.